Gaps in a status report can be silently smoothed over unless the prompt says how to treat them. Claude in Claude.ai may find nothing for a work stream because nobody discussed it in Slack or the Drive files were not updated. Adding the instruction "If you don't find information for a work stream, note that explicitly rather than omitting it" asks Claude to flag the gap, and the preferred result is a plain note such as "no progress documented."